A second client that joins a remote Claude Code session can't overwrite the hooks that the first client registered, since Claude Code ignores `hooks` on a repeated `initialize` request sent to a remote session. A repeat that arrives over the CLI's stdin is treated differently: its hooks are registered and take the place of the earlier ones. The first initialize of a session also registers its hooks. With TypeScript Agent SDK v0.3.238 or later, the outcome shows in `SDKControlInitializeResponse`: `false` for ignored and `true` for registered, in the field `hooks_applied`.